`BetaManagedAgentsSessionMultiagent` is the resolved multiagent orchestration configuration returned on a `session` in the Claude Managed Agents beta Sessions API. It takes one of two forms. `BetaManagedAgentsSessionMultiagentCoordinator` is a resolved coordinator topology, and `BetaManagedAgentsSessionMultiagent20261001` is a resolved configuration with three members, as copied to the session at creation.

```
BetaManagedAgentsSessionMultiagent =
  BetaManagedAgentsSessionMultiagentCoordinator or
  BetaManagedAgentsSessionMultiagent20261001
```